**Q: With no registry access, what does the Clinical Trial Forecast skill actually type into web search to find a trial?**

Claude starts with the trial's NCT id, its ClinicalTrials.gov identifier. Once it knows the trial's acronym or title, it searches for that as well. These instructions come from reference/sources.md in the Clinical Trial Forecast skill, part of Anthropic's anthropics/life-sciences repository. They apply only in a run that has no registry connector and no web fetch but is allowed to use web search, where the trial's record has to be assembled from search results.